**A value remains after its line was removed**

Removing a field from a resource file usually empties it on the Claude API resource, yet sometimes the old value stays. That happens when the API offers no way to clear that field. Fields that your file never set are likewise left as they currently are. These are the update rules of `ant apply` (`ant` CLI 1.30.0 or later): a deletion takes effect only where the API permits clearing.